"Always use semantic commit messages" is an example of a personal preference, one held by an individual developer and not agreed across a team. In Claude Code, such preferences should go in local files, according to Anthropic's article on steering Claude Code dated June 18, 2026. Preferences that are team-wide but tied to one particular codebase have a different home, which is project-level files such as a project-level CLAUDE.md.